**Q: I was made a channel manager for Claude Tag. What can I do that ordinary channel members can't?**

You get more controls through the Configure link, found in the footer of any Claude reply in a Slack channel. For the channels assigned to you, you can set the default model, repositories, connections, and plugins.

That comes on top of the two settings the Configure page offers more widely: the channel's instructions and whether Claude replies there without an @-mention. Ordinary channel members can change those two unless an admin restricts editing. The manager role covers your assigned channels, so open the Configure link from a reply in the channel you intend to change.